One Messages API request can serve both the Claude models that think unprompted and those that think only on request. The way to get this is to enable adaptive thinking by setting `thinking` to `{"type": "adaptive"}`. In the Python code below, sent to Claude Opus 5.6, the loop checks `block.type` so that only text is printed, whether or not a thinking block came back.

```python
client = anthropic.Anthropic()

prompt = "Compare a flat monthly fee with per-seat pricing for a team of twelve."

response = client.messages.create(
    model="claude-opus-5-6",
    max_tokens=16000,
    thinking={"type": "adaptive"},
    messages=[{"role": "user", "content": prompt}],
)

for block in response.content:
    if block.type == "text":
        print(block.text)
```